**Refusing approval steps so a remote task doesn't wait**

An unattended task in a Claude Desktop SSH session can stall on a step that needs approval. Claude Code v2.1.319 or later on the remote machine can deny such steps rather than prompt. This also leaves out its question and plan tools, and both effects last until you take the key out, so delete it on your return. To turn it on, edit the remote machine's `~/.claude/settings.json` before starting the session and set `permissions.denyInsteadOfPrompting` to `true`.